Zoom OAuth follows three RFCs, according to the OAuth flows guide of the Zoom plugin in Anthropic's knowledge-work-plugins repository. RFC 6749 is the OAuth 2.0 Authorization Framework. RFC 7636 is PKCE, which stands for Proof Key for Code Exchange. RFC 8628 is the Device Authorization Grant. The guide links each one at datatracker.ietf.org, for example https://datatracker.ietf.org/doc/html/rfc6749.